During traffic spikes, the report-generating server that Samir operates gets more work than it can finish at once. He has nothing to ask the user in those moments, so he considered inventing a dummy question just to send a valid "not finished" reply.

The dummy question is unnecessary. Under the Model Context Protocol (MCP) 2026-07-28 schema, a server can return an `InputRequiredResult` that contains only `requestState` and no `inputRequests`. The schema presents this form as a load-shedding example:

```json
{
  "resultType": "input_required",
  "requestState": "eyJwcm9ncmVzcyI6IjUwJSIsInN0YXRlIjoicHJvY2Vzc2luZyJ9"
}
```

The result is valid because at least one of `inputRequests` or `requestState` must be present, and the `requestState` string satisfies that requirement alone. Samir leaves out the map of client requests entirely and keeps `resultType` set to `"input_required"`.